# Design review: feature list for an analytics MCP server

A team submitted this plan for a remote MCP (Model Context Protocol) server that people will use as a connector in Claude. The reviewer compared each item with what Claude's MCP client supports.

**1. "Serve over HTTP+SSE."** Change this. The transport is how Claude and the server exchange MCP messages, and Streamable HTTP is the one the MCP specification defines for remote servers. Claude does support the legacy HTTP+SSE transport, but Streamable HTTP is replacing it as HTTP+SSE is deprecated.

**2. "A query tool that returns a text summary, and a chart tool that returns an image."** Approved. Claude accepts both text and image-based tool results.

**3. "Expose saved report definitions and binary exports as resources, plus a weekly-summary prompt."** Approved. Tools, prompts, and resources can all be exposed, and resources can be text or binary.

**4. "Use a resource subscription to follow changes to a report."** Remove this. Resource subscriptions aren't supported in Claude yet, so no feature should rely on them.

**5. "Use sampling inside the summary tool."** Remove this too, since Claude doesn't yet support sampling. The same goes for advanced or draft capabilities, apart from Skills over MCP and file transfers.

**6. "Ask the user for a date range in the middle of the query tool's call."** Approved with a condition. MCP elicitation lets a server request input from the person during a tool call, using a form or a link. This is available on MCP specification version 2026-07-28, and the team should check where Claude shows these requests and what limits apply.